**I have the new key that replaces our legacy Claude workspace key. Is rolling it out only a matter of changing the secret?**

For a key scoped to one workspace, yes: replace the old value wherever the integration reads it, typically the `ANTHROPIC_API_KEY` environment variable or a secrets manager entry.

A personal or service account key scoped to the organization needs one more change. Each Claude API request must carry the `anthropic-workspace-id` header naming the workspace, or the API returns a 400 `invalid_request_error`. The Python SDK can set the header once for every request from a client:

```python
workspace_client = Anthropic(
    default_headers={"anthropic-workspace-id": "wrkspc_01AbCdEfGhJkLmNpQrStUvWx"},
)
```

The client reads the key from `ANTHROPIC_API_KEY`. Workspace IDs appear in the **ID** column of the Workspaces page in the Claude Console.